Checking whether a project's Anthropic SDK is up to date can start from machine-readable data. A team using the TypeScript package `@anthropic-ai/sdk` or the Go SDK, for instance, can compare its installed release with the newest one. Anthropic makes the current version numbers for the Claude API client SDKs and the `ant` CLI available as JSON at `https://platform.claude.com/docs/sdk-versions.json`.